The head of a small digital team at a regional furniture retailer is tired of her marketers, her designer and her one developer each working in a different tool to keep the company website running. She wants one place where all of them can work, and where an AI agent could pitch in too.

Webflow is one product that describes itself in those terms. It appears on the Claude Marketplace as an "Agentic Web Marketing Platform" with the label "Powered by Claude." The listing says it is used to build, manage, and optimize digital experiences and high-performing websites, and it names four kinds of users for its built-in tools: marketers, designers, developers, and agents. Her three human roles are on that list, and software agents are named next to them.